**Putting `/mcp` behind a token check on Cloudflare Workers**

Requiring a token on the `/mcp` path of a Cloudflare Workers MCP (Model Context Protocol) server calls for an OAuth authorization server, with endpoints for the CIMD/DCR auth flows, token issuance and a consent UI. Anthropic's `build-mcp-server` skill points to `auth.md` for how the protocol works and to Cloudflare's template `cloudflare/ai/demos/remote-mcp-github-oauth` for an example of the wiring. The authorization server side itself is supplied by a drop-in Cloudflare package that wraps the project's `McpAgent` class, `@cloudflare/workers-oauth-provider`.